An admin who wants Claude for Government members to have Chat in Claude Desktop, but neither Advanced file analysis nor Cowork, has had a single option for that since release 2026.10.21.1. On the Config pages, the admin opens the **Claude Desktop home** setting and picks **Chat only**. The new home screen that goes with this pick appears once Claude Desktop is at version 2.2553.0 or newer.